**`aux` and `id` on an html-plan `doc-claim`**

`doc-claim` is the element for one claim in the tree of claims that makes up an html-plan page. Two of its attributes are `aux` and `id`. The values `aux="shared"` and `aux="scope"` mark the two unnumbered last branches of the tree. An `id` makes the claim a destination for links written as `<a href="#id">`, and a link into a closed claim opens the way to it.

```html
<doc-claim aux="shared">…</doc-claim>
<doc-claim aux="scope">…</doc-claim>
```